A negotiated agreement with Anthropic that covers Microsoft Foundry is the document to read for data use terms on Claude calls through Foundry, if the customer has one. Otherwise Anthropic's data use terms are in the Commercial Terms of Service (https://www.anthropic.com/legal/commercial-terms) and the Data Processing Addendum (https://www.anthropic.com/legal/data-processing-addendum). In both situations, Microsoft's terms also apply to the customer's use of Foundry.